**Why a Bash diff may be missing, partial, or mixed**

Three situations make the Bash change record in a Claude Code `PostToolUse` hook less than a clean diff, and each has a boolean marker. If Claude ran `git stash`, `git checkout`, or another Git command that moves the working tree, no diff is taken and `skipped` is set. If a subagent's or other Bash tool call overlapped in the same repository, its changes may be mixed in, and `shared` is set. A diff that is partial or couldn't be captured sets `unavailable`. All live in `tool_response.bashEditDiff` (public beta, v2.1.269 or later).